**I tried connecting my Hotmail address to Claude and got an authentication error. So it's work accounts only?**

Personal accounts are supported on some plans; you likely picked the wrong sign-in option. The Microsoft 365 connector's work or school option returns an authentication error when you sign in with a personal account. On Free, Pro, Max, and Ultra plans there is a personal account option, which accepts personal Microsoft accounts such as Outlook.com, Hotmail, Live, or MSN. Choose that one for your Hotmail address. Team and Enterprise plans don't show the personal account option, so you won't find it there.